**Sequence: How /claim-chart Delivers a Finished Chart**

In the litigation-legal plugin from Anthropic's claude-for-legal repository, the `/claim-chart` skill directs Claude through these output steps.

1. **Confirm the matter.** Claude confirms the active matter before writing anything, so that one matter's chart never lands in another matter's folder.
2. **Choose the spreadsheet tool.** Claude asks whether the team uses Excel or Google Sheets, then follows the corporate-legal plugin's `tabular-review` pattern: the same cell-level citations, color coding by state, `Verified` column and schema sheet.
3. **Name the files.** The md, csv and xlsx outputs share a name set by chart type. Patent infringement uses `claim-chart-infringement-[patent#]-claim[#]-[target]-YYYY-MM-DD`, patent invalidity uses `claim-chart-invalidity-[patent#]-claim[#]-[ref]-YYYY-MM-DD`, civil charts use `element-chart-[count-slug]-[side]-YYYY-MM-DD`, and reviews use `chart-review-[subject]-YYYY-MM-DD`.
4. **Save to the right folder.** With matter workspaces enabled and a matter active, files go to the first path below; otherwise they go to the second. Claude surfaces the path and appends a one-line entry to the matter's `history.md`.

```
~/.claude/plugins/config/claude-for-legal/litigation-legal/matters/<matter-slug>/claim-charts/
~/.claude/plugins/config/claude-for-legal/litigation-legal/claim-charts/
```

5. **Give the readout.** Once the chart is written, a one-screen summary names the claims or counts, targets, jurisdiction and phase, and gives element counts by state. It presents the gap list (civil) or needs-evidence list (patent) as the priority list and says where the files are. It also reminds the reader that every cell is a lead and that the chart is a draft, not a contention, brief or order of proof.